**I plan to attach three 250-page PDFs to one Claude API request. Each is under the page limit, so I'm fine, right?**

No. The limits count the entire request payload, not each file. Three 250-page PDFs add up to 750 pages, which is over the maximum of 600 pages per request. And 600 is the higher figure: when the request's context window is under 1M tokens, the maximum drops to 100 pages.

Size works the same way. The first-party Claude API caps a request at 128 MB, a figure that varies by platform, and any other content you send alongside the PDFs counts toward it. Spread those three documents over more than one request.